**Q: Two vendor contracts on my desk both say "12-month cap." Would the claude-for-legal vendor review treat them as equivalent?**

Only if they cover the same damages, and the review is meant to check exactly that. The vendor-agreement-review skill in Anthropic's claude-for-legal repository instructs Claude to establish whether a liability cap applies to all liability or to direct damages alone. Its example is a 12-month cap on direct damages that leaves consequential damages uncapped, which it calls "a completely different position than a 12-month aggregate cap." An aggregate cap limits all liability together. Because the same headline period can hide either arrangement, the skill has Claude state both treatments in the finding: what happens to direct damages and what happens to indirect or consequential damages.